Developers who build an app with the Messages API, or an agent with Claude Managed Agents, sometimes need Claude to use a Model Context Protocol (MCP) server that is private. The first step is an access request, since the feature for this job is a research preview. That feature is the Claude Platform version of MCP tunnels.